A team trainer is preparing a short internal session on a Claude add-on for company knowledge and wants a slide listing its specialised helpers by name. The add-on is the Glean plugin for Claude.

The plugin includes six agents, each with its own job:

- activity-analyzer analyzes user activity data.
- codebase-navigator navigates internal code repositories.
- doc-reader reads and analyzes enterprise documents.
- enterprise-searcher searches enterprise knowledge across documents, Slack, email and other sources.
- meeting-analyzer searches and analyzes meeting transcripts.
- people-finder finds people by role, expertise, activity or organizational relationship.

These six agents are listed separately from the Glean plugin's six skills and two hooks, so the trainer should keep similar names apart. For example, find-expert is a skill, while people-finder is an agent.